**Q: We have about 250 API keys to report on. Can I list them all in one cost query?**

Not in a single filter. On the Claude API's beta endpoint `GET /v1/organizations/analytics/cost`, `api_key_ids[]` accepts at most 100 items. The same 100-item maximum applies to each of `actor_ids[]`, `actor_types[]`, `agent_ids[]`, `claude_project_ids[]`, `claude_tag_categories[]`, `claude_tag_user_ids[]`, `context_windows[]`, `deployment_ids[]` and `environment_ids[]`.

For 250 keys, split the list across three requests of up to 100 IDs each. Alternatively, skip the filter and send `group_by[]=api_key_id`, which returns a row for every key with cost in the range across pages, then pick out the keys you need.